**Keeping the running preview text current (Python, Claude Managed Agents beta)**

Displaying the reply so far means joining the `text` of every block in the snapshot's `content`. The snapshot begins when a message is announced, with no earlier state to pass, and grows as fragments arrive. The ID sits in a different place each time: the announcement, `event_start`, nests it at `event.event.id`, while a fragment, `event_delta`, exposes `event.event_id`. Both go through `accumulate_managed_agents_event`, with a `None` check before saving to your `previews` dictionary.

```python
if event.type == "event_start":
    snapshot = accumulate_managed_agents_event(None, event)
    if snapshot is not None:
        previews[event.event.id] = snapshot
elif event.type == "event_delta":
    preview = accumulate_managed_agents_event(previews.get(event.event_id), event)
    if preview is not None:
        previews[event.event_id] = preview
        print("".join(block.text for block in preview.content))
```